**Q: Am I right that the system-design skill in Anthropic's Engineering plugin already deals with storage and API contracts at the high-level stage, ahead of the detailed work?**

Yes. High-Level Design is the second step of the skill's five-step framework, and it lists four items: a component diagram, data flow, API contracts and storage choices. Both of the things you named are there.

The finer-grained counterparts arrive one step later. Step three, Deep Dive, takes up data model design and API endpoint design. So the contracts and the choice of storage appear in High-Level Design, alongside the component diagram and the flow of data, while endpoints and the data model are listed under Deep Dive. The skill is defined in engineering/skills/system-design/SKILL.md in the anthropics/knowledge-work-plugins repository.